**Q: My manager wants slide decks from Claude that actually look like our company made them. How would I set that up through the API?**

Pair a custom skill holding your brand guidelines with Anthropic's pre-built `pptx` skill, then describe the slides and ask for the brand standards. The Claude Cookbook tutorial (October 15, 2025) requests a title slide, a revenue chart and key achievements this way in Python:

```python
response = client.beta.messages.create(
    model="claude-sonnet-5-5",
    max_tokens=4096,
    container={"skills": [
        {"type": "custom", "skill_id": brand_skill_id, "version": "latest"},
        {"type": "anthropic", "skill_id": "pptx", "version": "latest"},
    ]},
    tools=[{"type": "code_execution_20250825", "name": "code_execution"}],
    messages=[{"role": "user", "content": """Create a 3-slide PowerPoint presentation following Acme Corporation brand guidelines:
Slide 1: Title slide for "Q4 2025 Results"
Slide 2: Revenue Overview with a chart showing Q1-Q4 growth
Slide 3: Key Achievements (3 bullet points)
Apply all brand colors, fonts, and formatting standards."""}],
    betas=["code-execution-2025-08-25", "files-api-2025-04-14", "skills-2025-10-02"],
)
```

Upload the brand skill first, since `brand_skill_id` comes from that upload.